**Q: I just installed the Legal Builder Hub plugin and have no idea which community skills suit my practice. Where do I begin?**

Run the first-run interview, which in Anthropic's Legal Builder Hub plugin (from the claude-for-legal repository) is also the tool that recommends a starter pack:

```
/legal-builder-hub:cold-start-interview
```

The interview asks about four things: your practice type, your industry, the size of your team, and how comfortable you are with tooling. From your answers it recommends a starter pack, meaning a set of community legal skills that match your profile. You choose which of the recommended skills you want, and the plugin installs the ones you pick.